Every Monday, Samuel prepares numbers for the marketing director of a garden centre chain. He spends the morning in Bloomreach with reports, analytics and the schedule of campaigns, and he is curious whether Claude has tools that touch this part of his job.

Loomi Connect, a plugin in the Claude marketplace for Bloomreach Marketing and Search accounts, lists several tools worth his attention:

- `calculate_report`
- `estimate_eql_cost`
- `execute_analytics_eql`
- `get_campaign_calendar`
- `get_catalog_usages`
- `get_cloud_organization_details`
- `call_tool`

The plugin's read access covers Marketing and analytics objects, among them reports, campaigns and catalogs, which are the things Samuel works with. To use the tools, he needs a Bloomreach account with Loomi Connect enabled, and he signs in via Bloomreach SSO with no separate API key for Claude. Claude then sees only what his own Bloomreach user is already allowed to see.